Marco works in a terminal all morning, sits in meetings with only his phone after lunch, and uses a browser at home. He wants to launch coding jobs that run somewhere other than his own machine, from whichever device is in front of him.

Claude Code cloud sessions, which run Claude Code on a cloud VM, have four starting points: claude.ai/code in a browser, the Claude mobile app, the Desktop app with **Cloud** selected, and the terminal. In the terminal, Marco runs:

```bash
claude --cloud
```

The places for chatting with a cloud session form a shorter list: claude.ai, the mobile app and the Desktop app. Marco can launch a job from his shell in the morning and send follow-up messages from the mobile app between meetings. He needs a Pro, Max, Ultra, or Team plan, or an Enterprise seat that includes Claude Code.